# User Type and Bot Type in Zoom Team Chat Integrations

Zoom Team Chat can be integrated in two ways, and the Team Chat get-started guide in the Zoom plugin for Claude asks developers to choose between them before doing anything else. The plugin is partner-built and lives at `partner-built/zoom-plugin` in Anthropic's `knowledge-work-plugins` GitHub repository. The two options are called the user type and the bot type.

| | User type | Bot type |
|---|---|---|
| API | Team Chat API | Chatbot API |
| Auth | `authorization_code` (User OAuth) | `client_credentials` |
| Endpoint family | `/v2/chat/users/...` | `/v2/im/chat/messages` |
| Messages appear as | the user | the bot |

The most visible difference is in the last row. A message sent through the Team Chat API shows up as coming from the user, while a message sent through the Chatbot API shows up as coming from the bot.

The other rows come with that choice. An integration that speaks as a user authenticates with `authorization_code`, which the guide labels User OAuth, and works with paths under `/v2/chat/users/...`. An integration that speaks as a bot authenticates with `client_credentials` and works with `/v2/im/chat/messages`.

Picking the type is Step 1 of the guide because an error here spreads to everything after it. The guide's warning reads: "If this decision is wrong, auth/scopes/endpoints will all mismatch." The auth method, the scopes (the permissions configured for the app) and the endpoints each depend on whether the integration is user type or bot type.